One hundred thousand employees upskilled on AI in one year, and one million the year after, were the goals reported in an Anthropic customer case study. The 100,000 figure applied to the year in which the case study was written. These were the forward-looking plans of Section, the AI workforce transformation company behind the Claude-powered coach ProfAI.